The mentor-requests component belongs to AI School by MakeBox, a plugin listed in the Claude marketplace. It handles a learner's requests to the AI School by MakeBox teacher, who is a human, through four actions: preparing, opening, following up and closing them. The listing says to use it when the learner wants to ask the teacher a question, check replies or add details to a request.